# Planning worksheet: sizing traffic that uses server-side fallback

Fill this in before enabling the `fallbacks` field (Claude API beta, header `server-side-fallback-2026-07-01`). The field lets a second model answer after a safety classifier refuses, so one request can contain several attempts.

**Line 1: input tokens.** Token counting doesn't accept `fallbacks`. Count once for each model, using that model's ID.

**Line 2: cache reads.** Assume the fallback model reads nothing from the first model's prompt cache, because a cache belongs to one model. Other context is missing too: preserved thinking blocks that the fallback model can't read, and images from MCP tools, which are left out with no error after the takeover.

**Line 3: output ceiling.** `max_tokens` bounds one attempt's output and nothing more. A stream that crosses attempts can total more than any single limit.

**Line 4: service tier.** Enter one value. Every attempt uses the request's `service_tier`.

**Line 5: speed.** If the request has `speed: "fast"` and the fallback model doesn't support it, the attempt runs at standard speed, under both `server-side-fallback-2026-07-01` and `server-side-fallback-2026-06-01`. Writing `speed: "fast"` on an entry whose model has no fast mode is a 400 error instead. Check `usage.speed` in production, since it is the only resolved setting that the response reports.

**Line 6: resumed requests.** With Resumable Messages, the fallback model starts the interrupted text again, so plan for repeated output. A request that resumes after `max_tokens` or the server timeout gets no fallback.

**Line 7: traffic to exclude.** Batch processing doesn't accept `fallbacks`. Calls made through an SDK client that uses client-side fallback raise an error when `fallbacks` is present, so move the calls that need server-side fallback to a client with no middleware.